During testing of a remote tabletop-game app, Jonas notices that when a friend switches their camera on mid-game, no picture appears, and he has written nothing that reacts to other players' cameras. The Zoom plugin's video-sdk skill marks the missing piece as critical for the Zoom Video SDK for Web: listening to the `peer-video-state-change` event, which reports changes in participants' video.

```javascript
client.on('peer-video-state-change', async (payload) => {
  if (payload.action === 'Start') {
    const element = await stream.attachVideo(payload.userId, VideoQuality.Video_360P);
    container.appendChild(element);
  } else {
    await stream.detachVideo(payload.userId);
  }
});
```

When `payload.action` equals `'Start'`, the handler attaches that user's video and appends the returned element to the page. For any other action, it detaches the video for `payload.userId`. `stream` is the media stream fetched after joining, and `container` is the DOM element that holds the videos.